A deployment app shows a green check mark whenever a background job finishes, yet one finished job actually contained a tool's complaint about bad input. The app's author read only the status. In Model Context Protocol (MCP) tasks as designed in SEP-1686 (created 2025-10-20), a task wraps another request, and some request types have their own way of reporting errors. A `tools/call` that returns `isError: true` is one example. Such a task should still reach `completed` status, with the error information carried in the result structure of the original request type. The author needs to call `tasks/result`, which returns a `CallToolResult` structure for a `tools/call` task, and inspect `isError` before showing success. SEP-1686 describes the experimental feature in the `2025-11-25` specification, and the current specification holds the authoritative requirements.